**What belongs inside the update struct?**

*I have `client.Beta.Agents.Update(ctx, agent.ID, ...)` typed out and I'm staring at the third argument. Goal: swap the system prompt on a Claude Managed Agents agent. Never used this Go SDK before.*

That argument is an `anthropic.BetaAgentUpdateParams`, and it carries two things here: the version you are updating and the new value. Put the agent's version in `Version`, wrapped with `anthropic.Int`. Put the replacement prompt in `System`, wrapped with `anthropic.String`.

```go
updatedAgent, err := client.Beta.Agents.Update(ctx, agent.ID, anthropic.BetaAgentUpdateParams{
    Version: anthropic.Int(agent.Version),
    System:  anthropic.String("You are a helpful coding agent. Always write tests."),
})
if err != nil {
    panic(err)
}
fmt.Printf("New version: %d\n", updatedAgent.Version)
```

Since each version is immutable, this change to the prompt creates a new version of the agent.